When a general partner team asks which holdings were marked up or down this period, by how much, on what stated basis and with what effect on the fund's NAV (net asset value), the Chronograph GP plugin for Claude has a component for the question. Working from Chronograph investment metrics, `chronograph-markup-markdown-brief` finds and sizes the valuation changes and orders them by NAV impact.